Looking for a method called "create", a Go developer building a weather-alert bot for sailors keeps scrolling past the right one. In the Anthropic Go SDK, a Messages API request goes through `client.Messages.New`, which takes a context and an `anthropic.MessageNewParams` value and returns a message and an error:

```go
client := anthropic.NewClient()
ask := anthropic.NewTextBlock("Write a short gale warning.")
params := anthropic.MessageNewParams{
	Model:     anthropic.ModelClaudeOpus5_6,
	MaxTokens: 1024,
	Messages:  []anthropic.MessageParam{anthropic.NewUserMessage(ask)},
}
message, err := client.Messages.New(context.TODO(), params)
if err != nil {
	log.Fatal(err)
}
fmt.Println(message.Content)
```

His expectation came from the other SDKs, which do say "create". Python, TypeScript (awaited) and Ruby use `client.messages.create(...)`. C# uses `await client.Messages.Create(...)`, Java uses `client.messages().create(...)`, and PHP uses `$client->messages->create(...)`. The request above targets Claude Opus 5.6.